When a driver asks a parking-garage assistant about opening hours, a small open-source model answers; everything else goes to Claude Fable 5.1. The developer stores those side answers in a separate log, fearing that foreign turns in the transcript would spoil Claude's earlier reasoning.

They can go in the same conversation. Under preserved thinking on the Claude API, the prefix check asks whether the conversation before a replayed `thinking` block is unchanged. Turns from a non-Claude model do not invalidate earlier thinking when three conditions hold:

- They are appended after the existing history.
- They are ordinary assistant messages with `text` and `tool_use` content and no `thinking` blocks.
- Nothing earlier changes.

Splicing an old side answer into the middle of the history would not meet the first condition, so each one should be added at the end when it happens.